**Claude Design: questions and answers on access and use**

*Where does Claude Design work?*
According to Anthropic's September 2026 update, Claude Design works inside any conversation with Claude, including Claude Code and the Artifacts tab, in beta on paid plans. Slide decks have a starting point of their own in Claude Slides.

*Which plans have it switched on?*
Pro, Max, and Team plans have Claude Design on by default. Enterprise has it off by default until an admin enables it under Organization settings > Artifacts, either for everyone in the organization or for specific groups.

*Who can see a shared link?*
For Team and Enterprise plans, the default is that links are shared inside the organization.

*Can a developer stay in Claude Code?*
Yes. A developer can ask for a design from a Claude Code session on desktop or in the terminal, or run this command to create, edit, and sync design projects:

```
/design
```

Options from there include importing a design into the codebase, turning code into a live prototype, and letting Claude carry a project all the way through.

*Does Claude Design have separate usage limits?*
No. Its limits are shared with the rest of a user's work with Claude, Claude Code included. Anthropic said this gives most people much more headroom and makes hitting limits less frequent.

*How can a larger team keep everyone on one design system?*
An admin role in Claude Design can approve a single standard system and lock down edits, so that the work follows company guidelines.